**Making a plugin easy to find in a Claude Code marketplace**

A maintainer shapes how a plugin appears in Claude Code through its entry in `marketplace.json`. Text for `/plugin` listings and details goes in `description`. A friendly UI label goes in `displayName`, and the plugin's `name` is the fallback when both the entry and `plugin.json` lack one. Grouping in the catalog uses the free-form `category`, search terms use the free-form `tags`, and signals about when Claude Code should suggest the plugin belong in `relevance`. Custom fields meant only for the maintainer fit in `metadata`, which Claude Code leaves unread.

```json
"description": "Formats code on request",
"metadata": { "team": "platform" }
```